Anneke, a QA engineer, has a written list of Zoom tools from a teammate, but she is unsure whether it matches what the server offers today. She also wants a quick test of whether her token was granted the right permissions.

The MCP OAuth setup guide in the partner-built Zoom plugin for Claude covers both questions. If her client exposes protocol inspection, she should use `tools/list` as the authority for the live Zoom MCP tool catalog, ahead of any list written down elsewhere. That advice applies only when the client offers such inspection.

For the permissions, the guide says to run a simple tool such as `recordings_list`, which verifies that the token has the correct MCP scopes. That particular tool needs the scope `cloud_recording:read:list_user_recordings`, which lists all cloud recordings for a user.